A `version` value sent with a Claude Managed Agents agent update (`POST /v1/agents/{id}`) has to match the agent's current version number. On a mismatch the API responds with a 409. This holds even when every field in the request already equals what is stored, so an update that would change nothing can still be rejected. To recover, re-read the agent and retry the update.